An event-ticketing company runs several features from one Claude API workspace: venue descriptions, refund replies and seat suggestions. The engineer on seat suggestions wants a Claude model that answers with this 400 `invalid_request_error`:

```text
In order to access this model, your organization or workspace must have data retention enabled.
```

She assumes there is a switch that applies to that one model.

The switch belongs to the workspace. To use a Claude model that requires data retention, call it from a workspace with 30-day retention enabled. That setting covers the workspace's requests to every model, including models that don't require retention. Enabling it on the shared workspace would therefore also apply to the venue descriptions and refund replies. She can enable it there with that scope in mind, or send the seat-suggestion calls from another workspace that has 30-day retention enabled.